**`TimeoutError`, `AbortError` and `http_error` in the Claude for Microsoft 365 add-in**

`TimeoutError`, `AbortError` and `http_error` are values of the `reason` field in `Bootstrap skill failed to load`. The Claude for Microsoft 365 add-in sends this warning log record to the organization's OpenTelemetry collector when an admin-provisioned skill, listed in a bootstrap endpoint's `skills` array, fails to load. The first two values both mean that the skill file's download took more than 15 seconds. The third means that the server hosting the file returned an error status, and the record's `http_status` field holds that status.